**Q: My research agent loops through dozens of tool calls. Can I tell Claude roughly how many tokens the entire job should take, so it paces itself?**

Look at task budgets on Claude Platform. A task budget gives Claude a token budget that covers the full agentic loop, and its purpose is to help the model self-regulate on long agentic tasks like yours. The budget is advisory, so treat it as guidance for the model. It is a different control from the effort parameter, which you set with `output_config.effort` in the Messages API to determine how much work Claude puts into a response. Effort is expressed as a level such as `medium` or `high`, whereas a task budget is a token amount for the whole loop.